**Before and after: moving live context out of a tutoring app's prefix**

A Python tutoring app calls Claude Fable 5.1 through the Claude API and replays its `thinking` blocks. Preserved thinking requires the conversation ahead of each replayed block to stay unchanged. The app ran these lines on every request:

```python
system = render("tutor.txt", now=datetime.now())
messages[0] = build_intro(student.current_unit)
```

The request-diff script `prefix_diff.py` reported two lines. `system[i] changed at char N` is the `system_rerendered` break, and a clock read beside a template rendered per request is its typical source. `messages[0] (user) content[j] changed at char N` is `first_message_rewritten`, caused by rebuilding the opening user message from live state.

```python
if session.is_new:
    session.system = render("tutor.txt")
    session.messages.append(build_intro(student.current_unit, started=datetime.now()))
system, messages = session.system, session.messages
```

Now the prompt's bytes are stored with the conversation and replayed. The start time, a per-session fact, sits in the first turn, which is written once and frozen. When the student changes units, an appended message describes the difference. New instructions from the app travel as appended `role: "system"` messages, which Claude Fable 5.1 accepts and some models, Claude Sonnet 5 among them, do not.

Files follow a placement rule based on trust:

- The grading rubric, which only the developer controls, may go in a system message.
- The student's own study preferences, which the student expects Claude to follow, can go in a user message.
- A worksheet downloaded from a forum, or any stored memory the student wouldn't expect Claude to trust, goes only in a `tool_result` block, beginning with its first version.

One trap remains for sessions already in progress: lifting text out of their opening message is itself a `first_message_rewritten` break.